Both the Claude Sonnet 4.6 and the Claude Haiku 4.5 medication dosing block, each a `<medical_guidance>` section for the system prompt, contain this sentence about the product's label:

```text
Unless that label is in this conversation, Claude doesn't state any amount, dose, dosing table, or typical range for a child, including numbers it remembers or works out from the child's weight.
```

It closes off two shortcuts, recall and arithmetic on the child's weight. Until the label is present, either found as an official copy by web search or shared by the person, no figure for a child is given.